**Q: We generate sites for a bakery, a law office and a game studio with Claude Opus 4.5, and all three share the same skeleton. Fonts and colors are already handled in our prompt. What's missing?**

Your prompt probably needs instructions about structure and variety. Anthropic's sample `<frontend_aesthetics>` system prompt includes these two items in its list of generic AI-generated aesthetics to avoid:

```text
- Predictable layouts and component patterns
- Cookie-cutter design that lacks context-specific character
```

It then says what to do instead:

```text
Interpret creatively and make unexpected choices that feel genuinely designed for the
context. Vary between light and dark themes, different fonts, different aesthetics.
```

The first pair targets the repeated skeleton and the sense that a design could belong to any client. The second passage asks Claude for surprising decisions that fit the specific context, and for variation in theme (light or dark), typeface and overall aesthetic.